Wage-and-hour thresholds, exemption criteria and final-pay timing change frequently and vary meaningfully by state, according to a skill in Anthropic's claude-for-legal repository. For that reason, the skill lists stating a rule from memory among the things it does not do. Claude is instead instructed to research the controlling primary authority, cite it, and check that it is still current before giving any answer. The skill that sets this requirement is `wage-hour-qa`, part of the employment-legal plugin.